`anthropic-version` and `x-api-key` are the two headers that a cURL request to the Claude Enterprise (claude.ai) user management endpoints sends. The first states the API version, and the second holds your Enterprise Admin API key. In this example, which lists members, shell variables supply the key and the version you use:

```bash
curl https://api.anthropic.com/v1/organizations/users \
  -H "x-api-key: $ANTHROPIC_API_KEY" \
  -H "anthropic-version: $API_VERSION"
```